**We moved from inline images to uploaded file IDs, and Claude's resize rejections got vaguer. Did we break something?**

Nothing is broken; the source type explains it. When an image marked `"transformations": { "oversized_image": "error" }` would be resized, the Messages API names its position only if it's embedded as base64, with a leading prefix like `messages.0.content.0:`. Images supplied by file ID or URL are checked once their bytes have been fetched. Their rejection uses the same message about dimensions and target size but has no position prefix, so it doesn't identify which image failed. If pinpointing the offending block matters in a multi-image request, embedded base64 is the form that gives you the position.